# How to read an MCP tunnel with the `anthropic_beta_tunnel` data source

These steps look up an existing MCP tunnel, the connection through which Anthropic reaches MCP servers in a private network, using the Anthropic Terraform provider (`anthropics/anthropic`, public beta).

**1. Authenticate with the right credential.** Use a workload identity federation token that has the scope `workspace:manage_tunnels` or the scope `org:admin`. An API key will not work, and neither will a login made with `ant auth login`, because the API refuses both.

**2. Pass the tunnel's ID.** The only required argument is `tunnel_id`, a String of the form `tnl_...`. Replace the placeholder below with the real ID.

```hcl
data "anthropic_beta_tunnel" "example" {
  tunnel_id = "tnl_..."
}
```

After the read, the same ID is also available in the read-only `id` attribute.

**3. Add beta values only if you need extra ones.** The data source always sends `mcp-tunnels-2026-06-22` in the `anthropic-beta` header, so you do not have to list that value. The optional `betas` argument, a List of String, adds more values on top of it and on top of the `betas` set on the provider.

**4. Fetch the tunnel's token separately.** The tunnel has its own token, which is not among the data source's attributes. Terraform does not store it, so get it from the Console or from the API.